A team building a game-studio bug-triage bot wants a timeline that shows when each step of an agent session was completed. Their workaround stamps each item with the local clock on arrival, which records when the bot read the item.

Claude Managed Agents already supplies the time they want. Events on the session stream carry a `processed_at` field, a timestamp in ISO 8601 format that is set when the event finishes processing. In the TypeScript SDK, with `addToTimeline` as the bot's own function:

```ts
const stream = await client.beta.sessions.events.stream(session.id)

for await (const event of stream) {
  if (!('id' in event)) continue // live previews have no id
  if (event.processed_at) addToTimeline(event.id, event.processed_at)
}
```

The value check is there because client-sent events such as `user.message` have `processed_at` set to `null` while they are queued behind earlier events.